One lathe sent no numbers for yesterday, and the operations analyst who prepares the plant's review worried that it would count as a dead machine and drag the averages down.

The claude-for-manufacturing plugin rules that out in its floor layout contract, which governs the floor view that `daily-production-report` draws from the saved layout. If a machine on that view has no row in the figures block, it is labelled "No data" and shown in grey. It is also left out of every average. The contract states that such a machine is never shown as 0%.

For the analyst, this means the averages are computed without the silent lathe. A grey "No data" shape tells her that the machine's row is absent from the figures block. It makes no claim that the lathe produced nothing.